**Image blocks in a transcription request (Anthropic Python SDK)**

An image block is an item in a user message's `content` list with `"type": "image"`. Its `source` field holds the type `"base64"`, a `media_type`, and the encoded `data`. For transcription with Claude, it is paired with a text block that carries the instruction. The Claude Cookbook transcription examples place the image block first.

```python
message_list = [
    {
        "role": "user",
        "content": [
            {"type": "image", "source": {"type": "base64", "media_type": "image/png", "data": base64_string}},
            {"type": "text", "text": "Transcribe this text. Only output the text and nothing else."},
        ],
    }
]
```

Here `base64_string` is the base64-encoded PNG file.